A `[runner:fatal]` line containing `runner record gone server-side`, or `poll auth failed` after a longer outage, can appear when a runner in a Claude Code self-hosted environment (public beta, Team and Enterprise plans) reconnects after being removed. Removal can happen once the runner has been unable to reach Anthropic for longer than its lease, as when the host machine sleeps. On reconnecting, the removed runner exits, and it won't re-register on its own. This lost-contact case calls for a restart, except for on-demand runners, whose work orders are single-use.